A museum audio-guide generator worked on Claude Platform on AWS (the Anthropic-operated Claude API accessed through AWS) until its developer swapped a ready-made permission set for a narrower hand-written one. Calls now return a 403 `permission_error`.

Every principal (AWS identity) calling the API, with SigV4 or an API key, needs `sts:GetWebIdentityToken` and `sts:TagGetWebIdentityToken`, because the gateway calls AWS STS as that principal to obtain a JWT for Anthropic. Among the five AWS managed policies, those documented as including both are `AnthropicFullAccess`, `AnthropicLimitedAccess`, and `AnthropicReadOnlyAccess`; administrator access has them too. A custom policy must grant them itself, with statements like these:

```json
[
  {
    "Effect": "Allow",
    "Action": "sts:TagGetWebIdentityToken",
    "Resource": "*"
  },
  {
    "Effect": "Allow",
    "Action": "sts:GetWebIdentityToken",
    "Resource": "*",
    "Condition": {
      "ForAnyValue:StringEquals": {
        "sts:IdentityTokenAudience": [
          "https://api.anthropic.com",
          "https://platform.claude.com"
        ]
      },
      "StringEquals": {
        "aws:CalledViaLast": "aws-external-anthropic.amazonaws.com"
      }
    }
  }
]
```

The error message names the denied action, which shows the developer which permission is missing.